**Simultaneous tasks in the unified Claude experience**

The unified Claude experience, which combines chat and Claude Cowork in one conversation, lets a user have several tasks running at the same time. Claude works through the steps of each task on its own. The experience is available on Pro, Max, and Ultra plans, and on Team and Enterprise plans where **Chat and Cowork unified** is turned on.